**Can I paste the file text into a normal user message?**

*Claude asked to view a file through the memory tool. I was going to reply with the contents as ordinary chat text, maybe with an ID I generate. OK?*

Use a `tool_result` block, and reuse Claude's ID. For each memory tool request on the Claude API, your application runs the operation against its own storage and returns a block of this shape:

```json
{
  "type": "tool_result",
  "tool_use_id": "toolu_01C4D5E6F7G8H9I0J1K2L3M4",
  "content": "..."
}
```

The `tool_use_id` value is copied from the `id` field of the `tool_use` block in which Claude made the request. Here, Claude's request carried `"id": "toolu_01C4D5E6F7G8H9I0J1K2L3M4"`. The `content` field holds the operation's output, such as a directory listing or file text. Send the conversation back afterward so Claude can continue.